One `if` statement can both detect that Claude refused a request and hand over the refusal's details ready to read. With the Anthropic C# SDK, the first half of the condition compares the stop reason with `"refusal"`. The second half tests the details object for null while giving it a name. The category's value is then read through a null-conditional call to `Raw()`, and the explanatory value through `Explanation`, both on the bound `StopDetails`.

```csharp
if (response.StopReason == "refusal" && response.StopDetails is { } details)
{
    var category = details.Category?.Raw();
    var explanation = details.Explanation;
}
```